**Q: Our platform team will ask: does Binder Gauntlet on Kubernetes need node access or secrets in its pods? I told them I didn't think so.**

You told them correctly. The Binder Gauntlet cluster guide in anthropics/life-sciences describes a least-privilege setup with four parts: an identity scoped to a single namespace, no node access, no service-account token in any pod, and no secrets mounted. Its reason for leaving secrets out is that no step needs one.

The token part shows up in the Job spec as a required setting:

```yaml
automountServiceAccountToken: false
```

The guide also advises checking the namespace Role against your cluster's admission policies, since some sites require quotas, priority classes or pod-security labels on the namespace.